**I'm new to server-side tools. When the Messages API pauses in the middle of a long research task, what exactly do I send back?**

Send back everything Claude returned, as an assistant turn. The Claude Cookbook's agentic search harness, published June 25, 2026 for the Anthropic Python SDK, serializes every content block of the response and appends it to `messages`:

```python
messages.append(
    {
        "role": "assistant",
        "content": [b.model_dump(exclude_none=True) for b in response.content],
    }
)
messages[:] = truncate_to_last_compaction(messages)
```

The second statement matters when server-side compaction is on, meaning the API summarizes history once the conversation hits a token trigger. `truncate_to_last_compaction` is a helper defined in the harness: it drops history before the latest `compaction` block and keeps the original user prompt. The server already discarded that history, and resending it can exceed the 32 MB request-body limit on long runs. Then call the API again.